**Worked example: a one-letter answer with a prefill on Claude Opus 4.5**

A quiz grader needs only the letter of a multiple-choice answer. In the Claude Messages API, a prefill can do this on models that accept one, namely Claude 4.5 and earlier models not retired on the platform in use. A prefill is a developer-written `assistant` message placed at the end of `messages`; the same message in any other position does not count as one. Its purpose is to control the opening of the response, for instance to impose a format or skip a preamble.

This Python SDK request runs on Claude Opus 4.5:

```python
import anthropic

message = anthropic.Anthropic().messages.create(
    model="claude-opus-4-5-20251101",
    max_tokens=1,
    messages=[
        {
            "role": "user",
            "content": "What is Latin for ant? (A) Apoidea, (B) Rhopalocera, (C) Formicidae",
        },
        {"role": "assistant", "content": "The answer is ("},
    ],
)
print(message)
```

The prefill stops just before the letter, so the letter is what Claude Opus 4.5 writes first. One letter is all that is wanted, so `max_tokens` is `1`; longer answers call for a larger value.

```json
{
  "id": "msg_01Q8Faay6S7QPTvEUUQARt7h",
  "type": "message",
  "role": "assistant",
  "content": [{"type": "text", "text": "C"}],
  "model": "claude-opus-4-5-20251101",
  "stop_reason": "max_tokens",
  "stop_sequence": null,
  "usage": {"input_tokens": 42, "output_tokens": 1}
}
```

The response has the usual Messages API fields: `id`, `type`, `role`, the `content` array, `model`, `stop_reason`, `stop_sequence` and `usage`. Here `stop_reason` reads `max_tokens` rather than `end_turn`, because the request ended the response after one token. The `text` value is `C` alone, since the API returns the continuation without the prefill. Code that wants `The answer is (C` has to concatenate the prefill and `text` itself.